Which directory a skill's file patterns are checked against can explain why the skill stays inactive in Claude Code. Normally it is the primary working directory: patterns must be relative to it, and the files Claude reads, edits, or writes must sit within it. Claude's current directory takes that role when you aren't in a Git repository, when an Agent tool or workflow subagent handles the files, or after Claude uses `cd` to enter a nested repository, a worktree, or an added directory outside the primary one. These checks apply to skills that set the `paths` field.